Claude Fable 5.2 (`claude-fable-5-2`) carries over the API surface of Claude Fable 5.1. Thinking is always on, and effort defaults to `high`. Prefill is not supported, and neither are sampling parameters. A forced `tool_choice` returns a 400, and responses can end with the `refusal` stop reason. The tokenizer is unchanged, prompt caching has a 512-token minimum, the context window is 1M tokens, and output is capped at 128K tokens.